**Usage-pattern analysis with user data protected**

How can usage patterns be analyzed while the data of users stays protected? The Anthropic Privacy Center at privacy.claude.com takes up this question for customers of the API, the Console, and the Team and Enterprise plans in its Commercial Customers collection. The name attached to this analysis is Clio, and the relevant article is "How does Clio analyze usage patterns while protecting user data?"